# Worked example: branching a conversation with `forkSession()` in the TypeScript Agent SDK

A developer has a session in which the agent discussed a caching design and then spent many turns on one approach. She wants to go back to the fourth message and explore a different approach without disturbing the existing conversation.

The TypeScript Agent SDK provides `forkSession(sessionId: string, options?: ForkSessionOptions): Promise<ForkSessionResult>` for this. It copies a session's transcript into a new session and leaves the original unchanged.

```typescript
import { forkSession, getSessionMessages, query } from "@anthropic-ai/claude-agent-sdk";

async function tryAlternative(originalId: string) {
  const messages = await getSessionMessages(originalId);

  const { sessionId } = await forkSession(originalId, {
    upToMessageId: messages[3].uuid,
    title: "Caching: write-through variant"
  });

  for await (const message of query({
    prompt: "Sketch a write-through design instead",
    options: { resume: sessionId }
  })) {
    console.log(message);
  }
}
```

**Choosing the branch point.** `upToMessageId` takes a message `uuid`. The copy runs up to that message and includes it. Here the value comes from `getSessionMessages()`, and a `uuid` that the application set on a streamed `SDKUserMessage` works too. Without this option, the entire transcript is copied.

**Naming the branch.** `title` becomes the fork's title. Had she omitted it, the SDK would have derived a title from the original session and added `(fork)` after it.

**Continuing the branch.** The call resolves to `{ sessionId }`, the UUID of the new session. Passing that UUID as `resume` carries the conversation forward on the fork.

One limit applies to the result. The original session's file checkpoints are not part of the fork, so she can't rewind the fork to a checkpoint that was captured before she forked.